Owner involvement is built into the preserved-thinking migration workflow for the Claude API. Three activities need the participation or approval of the person who owns the harness: a capture of real request bodies, a test slice, and each live replay. One judgment belongs to that person alone, namely which edits to earlier turns, the system prompt or the tool list are deliberate. The workflow targets models that check replayed `thinking` blocks, including Claude Fable 5.1 and Sonnet 5.5+.